Choosing how to connect to Zoom Realtime Media Streams (RTMS) comes down to control versus effort in the zoom-rtms skill of the partner-built Zoom plugin (anthropics/knowledge-work-plugins). A team with a custom protocol or another language takes the manual WebSocket route and accepts high complexity, as the whole two-phase protocol must be implemented. For most use cases the skill recommends the low-complexity option that takes care of the WebSocket handling: the `@zoom/rtms` SDK.